A platform admin, Grace, supports three Slack channels whose needs overlap without matching. Engineers need Claude to reach data, code, and monitoring; analysts need only data; incident responders need monitoring and code. She dreads updating the Datadog key in several spots.

Claude Tag handles this with multiple bundles, each a named set of connectors and related access, granted by capability and composed per channel. With separate `data-readonly`, `github-write`, and `monitoring` bundles, `#platform-eng` gets all three, `#gtm-analytics` gets only `data-readonly`, and `#incidents` gets `monitoring` plus `github-write`. Each credential is defined once, so rotating the Datadog key means editing one bundle and leaving the others untouched. Grace builds them on the **Bundles** tab in **Organization settings > Claude Tag**, which requires the **Owner** role or the **Claude Tag Admin** permission.